A field-service app shows technicians what an agent is doing while it drafts a repair plan. Technicians drive through dead zones, so the live view drops often. The developer's workaround fetches past activity, then reopens the live feed, and items still go missing between the two steps.

Claude Managed Agents has a recommended answer called the consolidation pattern, which overlaps the session's Server-Sent Events (SSE) stream with a history fetch. It is needed because the stream never replays missed events. On every connect or reconnect, the app does the following:

1. Open the stream, `GET /v1/sessions/{id}/events/stream`, first.
2. Fetch history with `GET /v1/sessions/{id}/events` to cover any gap.
3. Deliver the history events, then the stream events.
4. Deduplicate by event ID.

Opening the stream first closes the window the workaround left open. An event may then appear in both places, which the ID check handles.